**Which call, what verdict, and why**

An answer to a waiting tool call in Claude Managed Agents, now in beta, has to identify the call and state a verdict, and it can explain a refusal. The call is identified by its tool-use event ID, for instance `sevt_011CZkZbMpR8aS3Wtv5Yq2Ln`, placed in `tool_use_id`. The verdict, `"allow"` or `"deny"`, goes in `result` (C# and Go use `Result`). The explanation goes in `deny_message`. You can batch answers to multiple calls into one `events` request. Each answer is an event whose `type` is `user.tool_confirmation`.